`external_key_id`, the Workspace field in the Claude API's beta Create Workspace endpoint that points to a customer-managed encryption key (CMEK), takes the key's ARN as its value for an AWS KMS key on Claude Platform on AWS. On that platform, the organization's own key must be a single-Region key located in the same Region as the Workspace. If the key sits outside the Workspace's AWS account, the only way to attach it is by updating an active Workspace.